A founder with a handful of developers wonders how often a team that small can realistically release software. Tasklet offers one data point. According to Anthropic's case study, the business automation startup had five engineers and used Claude Code for all of its internal development. That team shipped production code 4+ times per day, and it had put out major architectural releases roughly every three weeks since launch. The two rhythms measure different things: one counts daily production shipments and the other counts large structural releases. CEO Andrew Lee summed up the arrangement by saying, "It's amazing what we can do with five engineers and Claude Code." This internal use was in addition to the Claude models that handled every LLM call in Tasklet's product.